A developer at an engineering consultancy is building a standby machine for the link between Claude and the firm's drawing index. Her idea is to archive the working machine's whole folder, unpack it on the new one and leave the archive in her home directory.

An added Docker Compose host on an MCP tunnel in Claude Enterprise needs a shorter list. After preparing the deployment directory and its `.env` file, she copies four items from the first host, the one set up first:

- `docker-compose.yaml`
- `config/`
- `data/tls.crt`
- `data/tls.key`

The two TLS files are there because an added host uses the first host's server certificate. Both need owner `65532` and mode `0600` on the new host. Any transfer copy, such as that archive, should be deleted. The connect token comes separately, as one named for the new host.